**Claude gift subscriptions need no credit card to redeem**

A Claude gift subscription can be redeemed without a credit card. The recipient completes redemption on the web at claude.ai/gift/redeem and does not have to supply card details to do it. Recipients with an active iOS or Android subscription still need to wait until that subscription ends before they redeem.